**Composing MCP tool calls with model-written code**

A Model Context Protocol (MCP) client can have the model write code that invokes tools, run that code inside a sandbox, and hand back nothing except the final result. Several tool calls get composed this way, and MCP tools and resources are used more efficiently than when the model calls each tool itself. The cost is that the client has to implement the sandbox. The name for this pattern is programmatic tool calling, also referred to as "code mode".